Mode 1 of the closing-checklist skill, part of the corporate-legal plugin in Anthropic's claude-for-legal repository, builds a deal's first checklist from the purchase agreement, whether signed or near-final. It extracts three things: every condition precedent, every closing deliverable and every covenant with a pre-closing deadline. Each one becomes a checklist item with a cite to the part of the agreement it came from. Since conditions precedent appear in different places in different agreements, the skill tells Claude to read the actual section headings.